A thumbs-up or a one-word "go" names neither the action nor its target. When Claude Fable 5.2 is waiting to continue, or needs sign-off on a step, the better message states precisely what should happen next. "Yes, run the migration on the staging database" identifies both the operation and the database, which a plain "continue" leaves unsaid. Writing out the wanted action in this way is Anthropic's guidance on approvals for Claude Fable 5.2.